**One header per `check-gateway` run**

`cma-server check-gateway` sends valid and invalid agent tokens to an MCP gateway for self-hosted Claude Managed Agents, and each run covers one header. With no extra flag, that header is `Authorization`. Adding `-agent-token-header` switches the run to `Agent-Identity-Token`, so checking both headers takes two runs.

```bash
./cma-server check-gateway -config check-gateway.yaml -agent agent_011CYm1BLqPXpQRk5khsSXrs \
  -url https://mcp-gateway.example.com/tickets -agent-token-header
```

Here `check-gateway.yaml` is a settings file made for the command, and `-agent` takes the ID of an agent that the gateway allows.